While reading a scan report on his team's booking service, a backend developer spots one bug with two ratings and wonders which to trust. In the Claude Security plugin for Claude Code, researcher agents report findings and a verification panel votes on them. When the panel's confirming voters rate a finding lower than its researchers did, the workflow lowers the severity before the report is written.

The plugin's `report-spec.md` treats the severity in `findings.json` as final. The field `coverage.severityLowered` names each lowered finding with both ratings. The Security Lead, the role that writes `CLAUDE-SECURITY-RESULTS.md`, is told to state the change in that finding's **Verification.** line and not to restore the originally reported severity. The lower rating is the one that stands, and the researchers' higher rating appears there as disclosure.